An infrastructure engineer at a travel company likes to know where things run. When colleagues hand longer jobs to Claude, he wonders whether their work shares an environment, and whether the logins for their linked apps sit in the same place the work happens. Anthropic describes the design for the new Claude experience on Enterprise. Each cloud session runs in its own isolated virtual machine, a separate software-based computer, so sessions don't share one. Connector credentials, which give Claude access to linked tools, are kept outside that virtual machine. Anthropic lists this among its protections for sensitive business data, which it says it is continuing to harden as Claude takes on longer, more complex work. The statement applies specifically to cloud sessions in the new Enterprise experience.